A token-exchange request in Workload Identity Federation for the Claude API trades an identity provider's JWT for an Anthropic access token, and it always passes three identifiers. These are the federation rule ID (`fdrl_...`), the service account ID (`svac_...`) and the organization ID. When the rule covers more than one workspace, the workload passes its workspace ID as well. The rule and service account IDs are worth noting when the Claude Console's Connect workload wizard creates those resources.